**I couldn't get to London on 20 May 2026. Code with Claude: Extended had a livestream for remote viewers, right?**

No. Anthropic stated ahead of the event that Code with Claude: Extended would not be livestreamed. Its plan for people outside the room was recordings: the sessions were to be recorded and made publicly available after the event. For someone unable to attend this second day for independent developers and early-stage founders, those recordings were the announced way to see the sessions.